Rolling back seemed simple for the developer behind a sports league's fixtures tool: the new signing authority was abandoned and the main server returned to the previous one. A second server hasn't been touched since, and the plan is to delete the abandoned entry today.

Hold off if this is a Claude Enterprise MCP tunnel. When you went back to the old certificate authority (CA), and a proxy, including one on an added Docker Compose host, might still serve a certificate from the new CA, you have two options before revoking anything:

* Add the new CA's fingerprint to your list of CAs in use, so that the Owner leaves it alone.
* First finish going back to the old CA on each host.

Revoking too early makes requests fail immediately on any install still using that CA. For research preview tunnels, release 3.0.0 or later is required.